# Design note: storing telemetry destination creation events

An inventory tool reads `platform_telemetry_destination_created` activities from Claude's Compliance API (`GET /v1/compliance/activities`). Each one records that a telemetry destination was registered for the organization. This abbreviated event guides the storage design:

```json
{
  "type": "platform_telemetry_destination_created",
  "telemetry_destination_id": "tdst_01HX...",
  "endpoint_url": "https://collector.example.com",
  "traces": { "enabled": true, "content_mode": "metadata_only" },
  "workspaces": { "type": "include" }
}
```

**Treat `endpoint_url` as an origin.** It holds the scheme, host and port without a path. Older events can contain the whole URL as stored, so the column must accept both shapes.

**Keep the traces URL nullable.** `traces.endpoint_url` gives the scheme, host and port of a separate traces URL, and older events can again hold the whole URL. The example omits it, which means this destination has none and its traces go to the whole endpoint URL plus `/v1/traces`.

**Model two content modes.** `traces.enabled` says whether the destination receives traces. `traces.content_mode` is `"metadata_only"`, or `"content"` when the exported spans also carry message and tool content.

**Do not store a missing byte bound as zero.** `traces.max_content_bytes` is the most bytes of content that one exported span keeps. Its absence means the destination set no bound and only Anthropic's maximum applies.

**Build the workspace list from other events.** The `workspaces` object has only a `type`. `"all"` covers every workspace of the organization, `"include"` covers those on the destination's list, and `"exclude"` covers all except the listed ones. The workspaces that the same request put on the list arrive as separate workspace_added activities, so the tool joins them on `telemetry_destination_id`.